While testing a search index over cloud Cowork conversations, a developer at an architecture firm finds wording in a `user` message that the employee says he never typed. She goes looking for a flag that separates typed text from everything else.

The explanation is that Anthropic's servers can add text for Claude to a `user` message in any remote session, meaning any session served by the Compliance API's remote session endpoints for Claude Enterprise organizations. The transcript handles that added text unevenly: some of it is left out, and what remains isn't always marked.

Her index should therefore avoid two assumptions. A `user` message is not necessarily only what the person wrote, and it is not necessarily everything Claude received in that turn. Labeling results by role, without claiming who wrote them, fits what the transcript provides.